**Compaction at a token threshold: an exception to dropping messages**

Compaction at a token threshold (the `compact_20260112` edit in the Claude Messages API) normally lets you drop the messages that come before a `compaction` block. Async tools add an exception. If a call was still running at the block, keep those messages so that the call can still accept results. The end of the call isn't a signal to discard them: keep them after it ends as well.